Gaps of up to 30 seconds between events can occur when Claude Opus 5.6 streams a response under strict tool use or structured outputs, because the output comes in bigger chunks. A client with a short idle timeout needs a longer one. A stream can also leave a tool call incomplete and may close with an `error` event. Such a call should be discarded, neither executed nor returned in the next request, and the sign of it is a missing `content_block_stop` event.